**Can I treat a clean `doctor` run as proof that my MCP tunnel client is fine?**

*I want to tell my team the Claude Enterprise tunnel client is healthy and the fault lies elsewhere. It never connects, but `doctor` shows no failures.*

Hold off, because `doctor` passes each check in two situations that still need your attention. One is a tunnel at capacity, where a tunnel client refused at the limit waits and repeats `relay authenticated` in its log. The other is a log that shows `exceeds limit 100`. When the diagnostic is clean and the client still won't connect, read the tunnel client's log and check for both cases before looking elsewhere.